A novelist's assistant app sends a 200k-token manuscript along with each short question. After the developer set the manuscript up for reuse, the logs showed only 50 input tokens, and he suspected the book was being dropped.

The book is still there. With prompt caching on the Claude API, the usage field `input_tokens` counts only uncached tokens after the last cache breakpoint, the final `cache_control` marker. For a cached 200k-token document and a 50-token question, usage reads:

- `cache_read_input_tokens`: 200,000
- `cache_creation_input_tokens`: 0
- `input_tokens`: 50

The total is 200,050 tokens. When content is cached, `input_tokens` is typically much smaller than the full input. The developer's logging should record all three fields, because that breakdown is needed to understand both costs and rate limit usage.